# Design note: when a Claude Tag API client should resend a request

A client that provisions Bundles needs a rule for resending. A Bundle holds instructions, repositories, plugins, credentials and domain entries, and the Claude Tag API that changes it is a beta limited to Claude Enterprise organizations. Our client decides on `error.details.error_code`, because one status can have several causes.

Credential errors use three statuses. `create_outcome_unknown` has `503`, `credential_already_exists` and `credential_host_in_use` have `409`, and the others have `400`.

**Resend unchanged.** With `create_outcome_unknown`, the API couldn't confirm that it added the credential. Sending the request again adds no duplicate.

**Stop after a resend.** A resent add may return `credential_already_exists`, which means that a credential of the Bundle has the same `allowed_hosts` and `path_prefixes`. This is usually the one that the first request added, so no further action is needed. The client therefore tracks whether a request is a resend. On a first attempt, it reads the credential named in `error.details.credential_id` before changing anything, since that credential might hold another person's secret that can't be restored.

**Wait, then resend.** `plugin_not_available` (`400`) right after a plugin upload calls for a retry once the plugin's content scan finishes. At other times, the client reports `error.details.plugin_ids` so that someone can check each ID against the conditions for adding plugins.

**Edit before resending.** `plugin_limit_exceeded` (`400`) means that a request adding a plugin holds more than 200 distinct IDs in `plugin_ids`, so it must send 200 or fewer. `credential_host_not_allowed` (`400`) means that `allowed_hosts` or `auth.token_endpoint` includes a host that no credential may reach, one of Anthropic's own for example. The client must drop that host.